`effort`, the thinking configuration, and the `speed` setting are request settings whose change invalidates the Claude prompt cache. Edits to the system prompt or to a tool definition have the same effect. Structured outputs belong on the list too: switching the output format invalidates the cache for that conversation. These are examples rather than a complete inventory. After any of them, the affected part of the prefix on the Claude API is written again instead of read.